**`PreModelSwitch` and `PostModelSwitch` in Claude Code**

`PreModelSwitch` and `PostModelSwitch` are hook events that Claude Code added in version 2.1.251, released on August 28, 2026. They gave hooks three ways to act on a model switch: block it, confirm it, or annotate it. That release also extended an existing event. `SessionStart` hooks that run on resume began to receive two more pieces of information, namely how stale the session is and the estimated cost of re-caching it.